After his company approved a short list of plugin catalogs, Kenji found that a plugin he keeps in `~/.claude/skills/` no longer loads in Claude Code, while his simple skills there still work.

His plugin is a skills-directory plugin: a folder under `~/.claude/skills/` or a project's `.claude/skills/` that carries a `.claude-plugin/plugin.json`. These stop loading when any `strictKnownMarketplaces` allowlist is set in managed settings without a `skills-dir` entry. That entry matches no marketplace, and the administrator adds it next to the others:

```json
{
  "strictKnownMarketplaces": [
    { "source": "github", "repo": "your-org/*" },
    { "source": "skills-dir" }
  ]
}
```

One exception applies. If the administrator locks any customization type with `strictPluginOnlyCustomization`, skills-directory plugins stop loading whether or not the entry is present. The allowlist doesn't apply to plain skills, meaning a `SKILL.md` without that manifest.